**`context_management` and `betas` in the Claude Cookbook agent loop**

`context_management` is the Messages request parameter through which the Claude Cookbook's context engineering agent loop (Python SDK) passes context management settings to the Claude API, and `betas` carries the beta features to enable. Each is added to the request only when it has a value. The presence of `betas` also decides the method: `client.beta.messages.create` with betas, `client.messages.create` without them.

```python
if context_management:
    kwargs["context_management"] = context_management
if betas:
    kwargs["betas"] = betas

if betas:
    response = client.beta.messages.create(**kwargs)
else:
    response = client.messages.create(**kwargs)
```